Kwame is bundling a large library of style guides and sample documents so that Claude can use them in Cowork. His compressed archive is 90 MB, so he assumes it will fit, but the folder expands to 260 MB on disk.

The number that matters is the expanded one. A Cowork plugin is a package that extends what Claude can do, and each plugin package has two default limits: 200 MB of uncompressed size and 20,000 files. Kwame's package is over the size limit at 260 MB uncompressed, whatever the archive measures. He trims the contents until they total 200 MB or less, then counts the files, since a package of many tiny documents could stay under 200 MB and still pass 20,000 files.